A logistics company keeps its Claude plugins in a public GitHub repository, and an engineer wants a dry run before connecting it. She pastes the address from her browser, which ends in `/tree/main`, and gets `400`.

The Plugins API, available to Claude Enterprise organizations, checks public repositories with `POST /v1/organizations/plugin_marketplaces/validate_repository`. Its `repository_url` must have the form `https://github.com/{owner}/{repo}`, with an optional `.git` suffix. A longer path, another host, or a port other than 443 or 80 is refused. The endpoint also returns `400` when the URL is missing, carries credentials or runs past 2,048 characters, when the body is not a JSON object, or when it holds any field besides `repository_url` and `ref`. The branch belongs in `ref`, as in this Python SDK call:

```python
client = anthropic.Anthropic()

report = client.organization.plugin_marketplaces.validate_repository(
    repository_url="https://github.com/example-org/claude-plugins",
    ref="main",
)
```